**A Claude Code policy key that server-managed settings cannot deliver**

Organizations that distribute Claude Code policy through server-managed settings still need a device-level location for one key when they want Claude in Chrome to work alongside a deployed `managed-mcp.json`, the file that fixes the MCP server set. Claude Code (v2.1.282 or later) looks for this key only in a plist deployed by MDM, a registry key under HKLM, or a system `managed-settings.json`, using whichever one it selects on the machine. The key in question is `allowClaudeInChromeWithManagedMcp`, set to `true`.